**Scaffold script environment in Claude Code plugin evals**

A scaffold script, the Bash file named in `context.scaffold_script` to prepare a `claude plugin eval` case, starts in the empty workspace with a small fixed environment. It receives your shell's `PATH`, a `HOME` that points to the run's temporary home directory, `TMPDIR`, and a few constants such as `TERM=dumb`. No other variable from your shell is passed in, and the case's `EVAL_*` variables are withheld as well. Plugin evals run on Claude Code v2.1.269 or later.